Simulated-user evals, in which a second model plays the user and a judge grades the whole conversation, are a poor tool for measurement, according to Anthropic's "A guide to the anatomy of effective commerce agents" (September 2, 2026). Two non-deterministic systems interacting need larger samples, cost more per trial, are harder to judge, and produce failures that are hard to attribute. The guide finds them useful for spotting coverage gaps and for a general vibe check, and advises using them to discover cases, then writing each case as a snapshot: a constructed test state plus a test user message.